**Q: Writing raw HTTP requests to the Claude Messages API, no SDK. A snippet I copied from a `.parse()` call uses `output_format`. Should that go in my request body?**

Use `output_config.format` instead. That is the canonical API-level parameter for JSON outputs, the structured-outputs feature that holds Claude's response to a JSON schema. In a request it's a `format` key nested inside `output_config`:

```
output_config: {format: {...}}
```

The `output_format` name in your snippet is a convenience parameter. Some SDK methods accept it, `.parse()` being one example, which is why the snippet is fine in its own setting. Since only some methods take it, don't assume that it carries over. For direct HTTP calls and for `messages.create()`, write `output_config.format`.